`memory_toolset_20261030` is the `tools` entry that an agent needs in order to use a memory store when the Anthropic Terraform provider (beta) manages Claude Managed Agents on Amazon Bedrock (`platform = "bedrock"`). It is keyed by type:

```hcl
{ memory_toolset_20261030 = {} }
```

On the same platform, the agent's model is written as an inference profile ID. One example is `us.anthropic.claude-sonnet-5-5`.